Every time Olumide, a freelance game developer, sits down to write the one line that tells Claude Code when to use his new skill, he gets stuck on the wording. The example-skill template in Anthropic's claude-plugins-official repository offers a fill-in pattern for that line, the `description` field of SKILL.md:

```yaml
description: This skill should be used when the user asks to "specific phrase", "another phrase", mentions "keyword", or discusses topic-area.
```

The pattern covers quoted phrases a user might say, a keyword and a topic area. Olumide swaps in his own terms:

```yaml
description: This skill should be used when the user asks to "balance enemy stats", "tune a boss fight", mentions "difficulty curve", or discusses game balancing.
```

The template labels this a good description pattern and explains that the description tells Claude when to invoke the skill.